**Postmortem: a Claude Mythos 5.2 forecast that overstated cache costs**

*What happened.* A monthly forecast for a Claude Mythos 5.2 workload came to $664, while the same usage at the model's actual rates comes to $544. All requests were synchronous, so the Batch API's 50% discount on input and output did not apply.

| Usage | Tokens | Rate per MTok (million tokens) | Cost |
| :-- | :-- | :-- | :-- |
| Uncached input | 30M | $8 | $240 |
| Output | 5M | $40 | $200 |
| 1-hour cache writes | 4M | $16 | $64 |
| Cache reads | 200M | $0.20 | $40 |

*Cause.* The spreadsheet priced prompt cache reads at 10% of the base input price for every model, giving $0.80 per MTok and $160 in total. That percentage varies by model:

- 2.5% on Claude Fable 5.2, Claude Mythos 5.2, Claude Fable 5.1 and Claude Mythos 5.1
- 5% on Claude Opus 5.6, Claude Opus 5.5, Claude Sonnet 5.6 and Claude Sonnet 5.5
- 10% on other models

*Fixes.* The read percentage is now a per-model column. A row was added for 5-minute cache writes, which cost $10 per MTok on Mythos 5.2.

*Side finding.* Claude Opus 5.6 costs $4 input and $20 output per MTok, so its cache reads (5% of $4) cost $0.20, equal to those of Mythos 5.2. Claude Sonnet 5.6, at $2 / $10, reads from cache at $0.10. Claude Haiku 5.5 starts from $0.10 / $0.50. Moving this workload to Opus 5.6 would halve the input and output lines and leave the cache read line at $40.